Prescriptive steps are a hand-written plan that tells Claude exactly how to reason, stage by stage. On current Claude models, including Claude 4.6 and later and Claude Haiku 4.5, such a plan often yields weaker reasoning than a brief general prompt. The cause is that Claude's reasoning frequently exceeds what a human would prescribe. When writing a Claude API prompt for a hard problem, prefer a general instruction along these lines:

```text
Think thoroughly.
```